# How axt-verify matches an event to its leaf

The Access Transparency transparency log (beta) is an append-only, signed record that Anthropic keeps for each enrolled organization and serves through the Compliance API. Each event is stored as a leaf of a Merkle tree. Anthropic's open-source verifier, `axt-verify`, rebuilds the leaf from the event that the Activity Feed served and checks an inclusion proof, which must reproduce the root hash in a signed checkpoint.

**Versions.** The first byte of a leaf entry is its leaf version, which identifies the set of fields the leaf commits to. Several versions can coexist in one log, so a verifier rebuilds the candidate entries and accepts the event when the proof matches one. Nobody needs to track versions, but the installed release must rebuild the newest version the log writes.

**The leaf cannot be rebuilt.** A documented field that is not a string, a repeated field name, or a `type` that is absent or an unrecognized Access Transparency variant gives exit status `1`, a verification failure. The `events FILE` command skips rows of other activity types without failing them.

**The root hash does not match.** This is also status `1`. A release that cannot rebuild a version fails every event with that version, so when all new events fail together, check the release. If it is outdated, copy the state file, retain the copy and the output, and run the newest release on the original `--state` file. Failures on the newest release, or remaining after the upgrade, are a security finding.

**The event is inconsistent.** Status `1` also covers an in-window event whose leaf bytes or index changed or whose index vanished, an event pending for 24 hours since first seen, and one activity `id` at two indices, or twice at one index with different content, within one run or input file.